**Fetch allowance after `pause_turn`**

*Claude made four fetches, the response came back with `pause_turn`, and I continued it. With web fetch `max_uses` at 5 on the Messages API, do I get five fresh ones?*

You have one left, assuming Claude made those four calls directly. The limit belongs to the turn, and a turn can cover several requests. Two kinds of request continue a turn: one that resumes after `pause_turn`, and one whose last message contains nothing but `tool_result` blocks. Fetches from earlier requests in that turn are counted.

There are two exceptions. Earlier fetches that Claude ran from code execution through dynamic filtering (filtering fetched content with code, in `web_fetch_20260209` and later) aren't carried forward. And with Resumable Messages, in beta, resuming with a resumption token makes `max_uses` apply per request.